**Keeping conversations with Claude organized**

For people who want their conversations with Claude to be more organized and more efficient, there is a feature meant to streamline the workflow in exactly that way. The feature is called Projects. Anyone who wants to learn how it helps can begin with "Intro to Projects," which Claude Academy lists as a starting point on its Claude product page.